**Choosing between moving a program and allowing its key**

When Claude API calls from your code are blocked in an Anthropic-hosted Claude Code cloud session with **Limited** or **None** network access, the deciding question is whether the program needs to be inside the session. If not, your own servers, CI, or your machine can run it, and it goes on using the same Claude Console API key. For a program that can't leave the session, the alternative is to allow API keys from other organizations on the plan's **Capabilities** page.